A greenhouse monitoring service uses an agent to review sensor readings, and its small server sometimes answers with an error when the database is busy. The developer wants to know whether Anthropic will try again, how often, and how long the server has to recover.

Claude Managed Agents webhook delivery makes up to three attempts per endpoint per event. The waits follow jittered exponential backoff, meaning growing and randomized delays, between 5 and 120 seconds. A brief database stall can therefore be survived, while a longer outage can use up all three attempts, after which the event is dropped.

One exception applies: a response that triggers auto-disable of the endpoint is never retried. A `3xx` redirect, for instance, disables the endpoint on the first attempt. Because retries repeat the same `event.id`, the greenhouse handler should also dedupe on that value.